The head of a small legal department has always kept approval rules in his head. Now he wants to write them down in a form a tool can read, and he isn't sure what to record.

The escalation-flagger skill in Anthropic's commercial-legal plugin, from anthropics/claude-for-legal, expects an escalation matrix with four columns: `Can approve`, `Threshold`, `Escalates to` and `Via`. They record who has authority, up to what limit, who decides beyond it, and through which channel. The skill's sample has three tiers. A paralegal approves standard terms under $50K and escalates to counsel via Slack. Counsel approves non-standard terms within fallbacks under $500K and escalates to the GC (general counsel) via Slack or email. The GC handles everything else and escalates to the CFO/Board in a meeting. His real thresholds go under `## Escalation` in `~/.claude/plugins/config/claude-for-legal/commercial-legal/CLAUDE.md`.